Login for a used-camera marketplace runs on separate infrastructure. The homepage is on `example.com`, while browsers come back to `auth.example.net` after users approve access with their Claude accounts. Both domains are proven. A second auth server, `auth2.example.net`, is about to come online, and the engineer fears a wait because it doesn't share the homepage's domain.

No review starts. In Sign in with Claude, which is in beta, a live OAuth app can add a redirect URI (the post-sign-in return address) without review when the URI is under the same proven domain as either the homepage or an already registered redirect URI. Since `example.net` is proven, and proof covers subdomains, `auth2.example.net` qualifies through the registered URI.

Proof still matters: the new URI and the homepage must each be on a proven domain. A URI on any other non-local domain would start a review.